**Q: How does Block give thousands of people LLM access without handing out API keys?**

Block relies on the way it connects to Databricks, where it runs Claude. Bradley Axen, Block's Principal Data and Machine Learning Engineer, explained in Anthropic's case study that the connection can use OAuth with short-lived credentials. As a result, he said, every employee has access to the LLMs while Block avoids distributing and managing API keys. Security was a critical factor in Block's decision to use Claude in Databricks, and Axen said the company cares deeply about secure data integrations. The same infrastructure gives Block's platform team flexibility, letting it "flip a switch and make new models available to everybody."